`topSessions` is the last part of the object that `getUsageDashboard()` returns in the minutes-calculation guide of the partner-built Zoom plugin for Claude (anthropics/knowledge-work-plugins). It lists the top 10 Zoom Video SDK sessions of the current month. The example takes `usage.sessions`, where `usage` is the result of `calculateMonthlyUsage(year, month)`, sorts the sessions in descending order of participant-minutes and keeps the first ten.

```javascript
topSessions: usage.sessions
  .sort((a, b) => b.participantMinutes - a.participantMinutes)
  .slice(0, 10)
```